Early in a chat, Priya mentioned that her seventh graders were revising their consensus model and returning to the unit's driving question. Several messages later she asks for a new lesson without naming her curriculum. Will the earlier remarks count?

They do under the science reference of `k12-lesson-plan-creation`, a skill in Anthropic's anthropics/k12-teacher-skills repository. It tells Claude to look for signals of the OpenSciEd (OSE) curriculum anywhere in the conversation, not just in the current prompt. Three kinds of signal qualify: the explicit name ("OpenSciEd" or "OSE"), OSE-specific terminology (anchoring phenomenon, driving question, consensus model, "figuring out"), or context that makes OSE use probable. With signals present, the teacher is treated as "OSE-confirmed" and Claude proceeds. Without them, the teacher is "not OSE-confirmed". The label decides which curriculum branch applies before the lesson is drafted.